When something goes wrong while a team is using Claude in Amazon Bedrock and the team needs customer support, the inquiry belongs with AWS. There are two contacts to choose from. The team can get in touch with the AWS account manager who handles its account, or it can take the question to AWS Support.